**The "Update" button for a Claude default payment method**

"Update" appears next to the default payment method in Settings > Billing for Claude Pro, Max, and Ultra subscriptions bought on the web. Clicking it opens a payment update form for new billing or card details, and clicking "Update" again saves them. A card entered this way becomes the default payment method, and it is charged the next time the subscription renews.